`minimumVersion` sets a floor for Claude Code's auto-updates, keeping them from installing anything below a given version. `otelHeadersHelper` serves an unrelated purpose: it generates rotating OpenTelemetry headers by means of your own command. What they have in common is scope, as both can go in any settings file: user (`~/.claude/settings.json`), project (`.claude/settings.json`), local (`.claude/settings.local.json`), or managed.